`ANTHROPIC_PROFILE` and `--profile` can both name a profile that doesn't exist, and the latest Claude Platform `ant` CLI treats the two cases differently when no key or token is piped to the command. With `--profile`, API requests fail. With `ANTHROPIC_PROFILE`, they fail as well, except when `ANTHROPIC_API_KEY` or `ANTHROPIC_AUTH_TOKEN` is set in the environment.